**Q: Once Anthropic's Terraform has run, which parts of the Google Cloud setup are ours to edit?**

Treat everything that `customer-bucket-setup-gcs.tf` created as fixed. That Terraform file, downloaded from the Claude Console, builds the Google Cloud Storage bucket for customer-owned storage, the part of Enterprise Frontier Safeguards (beta) that keeps a workspace's Sealed Safety Data in your own cloud account. Altering what it built can cost you data or cut off Anthropic's access to the bucket.

Don't change or remove the file's rules, roles, grants or labels. Versioning has to stay on. The bucket already has its own lifecycle rules from the file, and you shouldn't add another lifecycle rule that deletes objects.